**Q: So Claude just merges whatever it likes into production at Anthropic, with nobody looking?**

It doesn't. Deputy CISO Jason Clinton wrote in his July 21, 2026 article on securing Anthropic's AI-native software development lifecycle that "agents aren't merging code to production unchecked." Anthropic tiers its codebase by risk and makes deliberate decisions about which parts to automate. Entire codebases have strict human approval processes.

Where Claude does review and merge code, Clinton says human accountability is still central. Every approval is logged with the signals and reasoning behind it, and humans review a risk-weighted sample of those approvals.